Address objects and address groups correspond to the tools `get_address_objects` and `get_address_groups`, while service objects and service groups correspond to `get_service_objects` and `get_service_groups`. These four object tools are listed in the Claude marketplace for a plugin that controls Palo Alto Networks PA-Series firewalls and Panorama with AI, called PanOS MCP.